A new systems administrator at an architecture firm, Tomás, reads a Claude changelog entry dated Sep 17, 2026 and stops at an abbreviation in the headline. His company set the desktop app up to use its own chosen provider, and he wonders whether the entry is about their setup.

The abbreviation "3P" stands for third-party. Claude Desktop on third-party (3P) sends model inference, meaning the running of the model to produce its responses, through a provider that the organization configures. Since Tomás's firm configured such a provider, the description matches what his colleagues use.

The match matters because the entry announced a built-in browser as available in Claude Desktop on third-party (3P). As an admin, Tomás can turn that browser on for Cowork and Code sessions, and it stays off by default until an admin does so.